**Q: I'm reading through the S&P Global tear-sheet skill for the first time. For the equity research version, I assume there's a separate data query for things like EBITDA margin and revenue growth, right?**

A: No, those figures are calculated. The equity research reference of the tear-sheet skill, part of the S&P Global plugin in anthropics/financial-services, instructs: "Compute derived metrics (growth %, margins) from raw data rather than querying separately." The historical financials query pulls raw values such as revenue, gross profit and EBITDA for the last four fiscal years. Rows of the Financial Summary like Revenue Growth %, Gross Margin % and EBITDA Margin % are then worked out from those values. The table displays three years, and the earliest year is used only to compute year-over-year growth.